**Q: Limits on reference audio for Seedance in the QuickDesign CLI?**

Seedance 2.0 R2V (reference-to-video) accepts `audio_urls[]` as a reference for the voice character it generates, and the QuickDesign CLI exposes it as `--reference-audio`. According to the QuickDesign skill's voice-continuity reference, the constraints are:

- The flag is repeatable, up to 3 audio references per call.
- Files are mp3 or wav.
- Each clip runs 2-15 seconds.
- The size cap is 15MB.

A 12-second mp3 extracted from an earlier segment fits the length window, while a 45-second track from a finished, concatenated video falls outside it.